A food truck's menu board is driven by a small C# program, and its developer tried to treat Claude's reply as a plain string to display as the daily special. What came back was an object, and he can't see where the sentence is.

In the Anthropic C# SDK, `client.Messages.Create` returns a message whose output sits in `message.Content` as a series of blocks. The way to reach the words is to loop over the blocks and call `TryPickText` on each one. When a block holds text, the `if` branch runs with a `textBlock` whose `Text` property carries it.

```csharp
using System;
using Anthropic;
using Anthropic.Models.Messages;

AnthropicClient client = new();

MessageCreateParams parameters = new()
{
    MaxTokens = 1024,
    Messages = [new UserMessageParam { Content = "Describe a mango taco in one sentence." }],
    Model = Model.ClaudeOpus5_6,
};

var message = await client.Messages.Create(parameters);

foreach (var block in message.Content)
{
    if (block.TryPickText(out var textBlock))
    {
        Console.WriteLine(textBlock.Text);
    }
}
```